# Decision guide: sign-in settings for the Claude apps gateway by identity provider

Developers sign in to the Claude apps gateway through your identity provider (IdP), configured in the `oidc` block of `gateway.yaml`. A few keys depend on which IdP you use.

| Your situation | Setting in `oidc` |
| - | - |
| The issuer is the Okta org server | `userinfo_fallback: true` |
| Okta, with managed policies that match on groups | `scopes: [openid, profile, email, offline_access, groups]` |
| Google | `extra_auth_params: { access_type: offline, prompt: consent }` |
| Entra app roles | `groups_claim: roles` |

**Is your issuer the Okta org server?** Then the fallback is required. That server can issue id_tokens with no email and no groups, and the gateway fills the gaps from `/userinfo`.

**Do your policies depend on Okta groups?** Requesting the `groups` scope is only half of the requirement. The groups claim filter on the Okta app must also allow the groups, or Okta won't emit them.

**Are you on Entra with app roles?** Name `roles` in `groups_claim` in place of `groups`.

An Okta org server deployment with group-based policies looks like this:

```yaml
oidc:
  issuer: https://example.okta.com
  client_id: 0oa1example2
  client_secret: ${OIDC_CLIENT_SECRET}
  allowed_email_domains:
    - example.com
  userinfo_fallback: true
  scopes: [openid, profile, email, offline_access, groups]
```

**Should developers see a message at sign-in?** The optional top-level `login_notice` key displays one, such as an address for access questions. Its audience is everyone who can reach the gateway, so write only what any of them may read.